**`400` and `404` in the Plugins API**

`400` from the Plugins API means invalid input, or an operation that does not apply to the plugin or marketplace. It is also returned for a query parameter that the endpoint does not recognize, and for an organization that is not a Claude Enterprise organization, with the text `this endpoint is not supported for this organization type`. `404` means that the resource was not found. It also appears when the API is not enabled for the organization, so that the endpoints read as nonexistent.